Mid-Ohio Food Collective is a nonprofit and Ohio's largest food bank. It serves a 20-county region across central and eastern Ohio, and it does so through more than 500 partner agencies and programs. The organization is the subject of an Anthropic customer case study, which describes it as a food bank that is also, less visibly, a software maker, responsible for a platform called FreshTrak.